REPL scripts that the model sends get their own treatment in Claude Code's sec-default mod, which keeps a person's mod from carrying out the model's calls early. Such a script stays remembered until the person's next prompt, whether it was allowed or not. When a mod's effect matches it, the effect is refused with no rule asked, because an allow of a script rests on the session checking the calls the script makes. A mod passes the script on with `next`.